**Update Bundle Plugins: what each form of `plugin_ids` does**

Update Bundle Plugins (Claude Tag API beta, Claude Enterprise organizations only) acts according to the value of `plugin_ids`:

| Value | Effect on the Bundle |
| --- | --- |
| List of IDs | Becomes the new list; repeats are ignored |
| `null` or empty list | All plugins are cleared |
| Field omitted | Nothing changes |

The empty list is `[]`, written `[]string{}` in Go, `List.of()` in Java, and `--plugin-id '[]'` in the CLI. A plugin absent from a list you send gets removed, and adding it back isn't always possible.